**Q: Beyond answering questions, what can a language model actually do once it's connected through the Model Context Protocol?**

According to Anthropic, the Model Context Protocol (MCP) allows large language models (LLMs) to go beyond chat and perform real-world tasks. Anthropic gives three examples, each pairing access to information with an action. A model can read an email thread and send a reply. It can access a codebase and deploy an update. It can review a design brief and generate a first draft. These tasks are possible because MCP, an open standard, creates a foundation for LLMs to connect with external systems, tools and applications in order to access data and take actions.